**Reusing a Google Cloud KMS key for Claude CMEK**

A key that already exists in Google Cloud KMS can serve for customer-managed encryption keys (CMEK) with Claude, but it has to be labeled first, or verification fails. This gcloud CLI command adds the label and keeps any existing ones:

```bash
gcloud kms keys update <your-key-name> \
  --project=<your-project-id> \
  --location=<region> \
  --keyring=<your-keyring-name> \
  --update-labels=anthropic-org-<ORGANIZATION_UUID>=true
```

The placeholder `<ORGANIZATION_UUID>` takes the lowercase Anthropic organization ID. New and reused keys alike need this organization label, `anthropic-org-<ORGANIZATION_UUID>`, set to `true`.